**Will a rerun discard the CA in `data/`?**

No. On a Docker Compose install of a Claude Enterprise MCP tunnel, a certificate authority (CA) found in `data/` survives the rerun, which is why that directory shouldn't be removed beforehand. The same directory receives the server certificate for the proxy and the CA written during the run. The piece doing this work is the setup component, `setup`, which is run only on the first host. Release 3.0.0 or later is required if the tunnel is a research preview one.